Five tools, three with names beginning in `list_` and two with names beginning in `search_`, make up the tool set of one legal and compliance research plugin in the Claude marketplace. The first group is `list_collections`, `list_my_accounts` and `list_projects`. The second group is `search_documents` and `search_entities`. All five belong to the Epiq AI plugin for Claude.